Shoppers at an independent bookstore's chat ask two kinds of question. "Which author events are still open?" depends on a calendar that changes by the hour. "What do staff recommend this month?" depends on a list that the backend loads each morning. The developer wants both kinds of answer attributed.

The Claude Messages API offers two ways to supply `search_result` content blocks, which are text passages with a `source` and a `title`. For the calendar, a custom tool returns the blocks in its tool result. This suits dynamic RAG (Retrieval-Augmented Generation): content is fetched at runtime, and Claude cites it in the response. For the staff list, the blocks go at the top level of the user message, which suits pre-fetched or cached content.

Claude cites both automatically once `"citations": {"enabled": true}` is set. Managed Agents accepts only the tool-result route.